**Q: Since updating, my Code sessions run Microsoft 365 write actions with no approval dialog. I never turned on any automatic mode.**

New Code sessions start in Auto mode by default, so you didn't have to. In Claude Desktop 20.12914.0 or later on third-party (3P) deployments, the Auto mode safety classifier decides, without a prompt, whether calls to most built-in Microsoft 365 write tools go ahead in a Code session in Auto mode. Before 20.12914.0, Claude asks before calls to Microsoft 365 write tools in a Code session.

To get prompts back, your administrator can set a tool to `"ask"` in `toolPolicy`. If no `toolPolicy` entry covers the tool, you can set it to **Always ask** yourself.